**Q: I left Bash out of `allowed_tools` in my Python Agent SDK app, so Claude no longer has a shell tool, right?**

No, Bash is still in Claude's toolset. In the Claude Agent SDK for Python, Claude has access to the full Claude Code toolset by default: Read, Write, Edit, Bash and others. The `allowed_tools` option of `ClaudeAgentOptions` does not remove anything from that set. It only auto-approves the tools it lists.

```python
from claude_agent_sdk import ClaudeAgentOptions

options = ClaudeAgentOptions(allowed_tools=["Read"])
```

With these options Read is auto-approved, while Bash remains available and falls through to `permission_mode` and `can_use_tool` for a decision. To block a specific tool such as Bash, use the `disallowed_tools` option, which exists for that purpose.